`{"type": "client"}` is a complete, valid `tool_info` object in an Inference hooks tool call frame, the request that lists Claude's tool calls for a Claude Enterprise organization's AI security server. Only `type` is on every tool. Fields that don't apply or aren't known, such as `toolset_name` or `origin`, are left out and never sent as `null`. The set of `type` values might grow: when one is unrecognized, the server should return a verdict rather than an error and shouldn't expect any other field beside it.